# How to start an offer review with /hiring-review

These steps cover the opening of a review with hiring-review, a skill in the employment-legal plugin of Anthropic's claude-for-legal GitHub repository. The skill reviews offer letters and restrictive covenants and checks jurisdiction.

**1. Bring the offer.** Run the skill with an offer letter file or a description of the hire:

```
/hiring-review
```

Attaching an offer, or asking "check this offer letter" or "can we use a non-compete here", is also the kind of request the skill is written for.

**2. Expect your configuration to be read.** The skill has Claude load `~/.claude/plugins/config/claude-for-legal/employment-legal/CLAUDE.md` for your jurisdictional footprint, hiring review triggers, restrictive covenant policy and offer letter template location. The review opens with the work-product header from the `## Outputs` section of that file, which depends on your role.

**3. Name a matter only if workspaces are on.** Matter workspaces are disabled by default for in-house users, and practice-level context applies. When they are enabled and no matter is active, Claude is told to ask which matter this is. Answer `practice-level`, or run:

```
/employment-legal:matter-workspace switch <slug>
```

Claude then loads the active matter's `matter.md` and writes outputs to that matter's folder. It is instructed never to read another matter's files unless `Cross-matter context` is `on`.

**4. Say where the person will work.** Step 1 of the workflow looks at the hire's place of work and not at the location of headquarters. A remote worker's home state or country governs. A hybrid worker's home state usually governs, but the skill has Claude check the offer letter's choice-of-law clause (the term naming which law applies), with the caution that it may or may not hold up.